`dreaming-2026-04-21` is the beta header that opens the dream endpoints of Claude Managed Agents. A request to those endpoints has to carry it, and `managed-agents-2026-04-01` cannot stand in for it, since that header alone grants no access to dreams. Dreams are research preview jobs that turn a memory store and past session transcripts into a new, reorganized memory store. SDK users get the header set for them, as in this Python call that lists dreams:

```python
for listed_dream in client.beta.dreams.list(limit=20):
    print(listed_dream.id, listed_dream.status)
```